# Timeline: files and handoffs in the Migration Kit's gap inventory step

This sequence follows what gets committed, written and handed over when `prompts/02-gap-inventory.md` from the Claude Code Migration Kit runs in Step 1 of a migration. The gap inventory is the table of per-site decisions that the target language forces.

1. **A draft RULEBOOK.md is committed.** It comes first because the inventory captures what the rulebook's defaults leave uncovered. `templates/inventory.tsv` supplies the inventory's columns.
2. **The site list is written.** Claude enumerates every place the gap appears using grep and scripts rather than judgment, and saves the list with a count. The inventory is finished only when each listed site has a row.
3. **The inventory gets a fixed, committed path.** Claude queues a rulebook rule pointing gap decisions to that path, since implementers learn of the inventory through the rulebook. The human applies the rule with the first amendment batch, never Claude.
4. **Rows are filled, reviewed, merged and audited** against the rulebook.
5. **Claude stops and reports.** The human sees the counts, the unresolved rows marked UNKNOWN and the conflict list, followed by an estimate for the stress test that comes next, given in wall-clock and active-attention minutes derived from the row counts. Implementers wait for the human's sign-off.
6. **One timestamped line is appended to `migration/cost-log.tsv`.** If the file is absent, Claude creates it with this header:

```
step\ttimestamp\twall_clock_min\ttokens\tsubagents\tmodel
```

Values are plain and tab-separated, without `key=` prefixes. Real values go in where they are available, and `unknown` fills the rest.